# Who reviews Claude's actions in Auto mode on an LLM gateway

Auto mode in Claude Desktop places a safety check on Claude's actions: the check reviews them and blocks those it judges risky. When an organization runs Claude Desktop through an LLM gateway, one of two reviewers does this work.

**The model provider behind the gateway** is the default reviewer. Its decision about each action is called a *verdict*. The review travels inside ordinary traffic: the session asks for it in its normal request, and the verdicts come back with the response. An action that receives a verdict therefore needs no separate request. The request also describes the session to the provider, with details such as folder paths and a user name.

**Claude Code's built-in safety check** is the second reviewer. It handles devices where the provider's review is turned off, and it can step in when a verdict fails to arrive. Unlike the provider's review, it sends requests of its own through the gateway, and the organization pays for them as it pays for the rest of its usage.

The built-in check is temporary. It ends on February 16, 2027, at 10 AM Pacific Time (18:00 UTC). The end applies to every organization and covers Code sessions, tasks, and scheduled tasks.

Announcements about the change use two shorter names for these reviewers:

| Term in announcements | What it refers to |
| - | - |
| Client-side checks | Claude Code's built-in safety check |
| Server-side checks | The model provider's review |